A max output token budget of 64k tokens is the starting point for Claude Opus 4.8 at the two highest levels of the effort parameter, `xhigh` and `max`. (Effort tunes intelligence against token spend.) The budget should be large at these levels because the model needs room to think and to act across its subagents and tool calls. The 64k figure is an initial value that you then tune for your workload.